Month-end at Henrik's manufacturing company means staff accountants pasting exports into Claude, explaining again which variances are big enough to matter, and reshaping workpapers by hand for the reviewers.

Anthropic's pre-built Finance plugin for Claude bundles finance skills and connectors, and customizing it replaces those repeated explanations. Henrik opens his plugins, selects Finance, and chooses Edit with Claude. In the session he connects the ERP or data warehouse. He shares the chart of accounts, materiality thresholds, and close calendar. As reference documents, he points Claude at last period's close package and the memo template.

Two skills show the difference afterward. `/variance-analysis` decomposes by the team's drivers and flags what crosses its thresholds, and `/reconciliation` produces workpapers in the team's format. Clicking Save plugin adds the customized version to his account.